**A reconnect that reports success while the claude.ai connector stays broken**

Suppose claude.ai has rejected the token from your Claude Code login and you type `/mcp reconnect <server>` without signing in first. Claude Code reports that the reconnect succeeded, yet the token remains rejected and the connector's state hasn't changed. Choosing **Reconnect** in the `/mcp` panel at that point shows `your claude.ai session token was rejected` instead. Both results belong to the error `claude.ai rejected the session token`, which clears when `/login` comes first and either reconnect method follows it.